A failed tool call can be reported to the Claude API's beta Messages endpoint (POST `/v1/messages`) in either of two equivalent ways, and a `tool_result` block has to pick one because the two fields cannot be combined. The first is `is_error: true`; the second is `status: "failed"`. Success works similarly: `status: "completed"` closes the call explicitly, and a result lacking `status` whose `is_error` is not true also counts as completed. Both of these blocks end a call as failed:

```json
{"type": "tool_result", "tool_use_id": "job-9", "is_error": true}
```

```json
{"type": "tool_result", "tool_use_id": "job-9", "status": "failed"}
```